**Scopes in the Zoom Phone API**

Scope names in the Zoom Phone API are defined per operation, and they frequently take a granular form. For that reason, the Phone reference file in the partner-built Zoom plugin for Claude (`skills/rest-api/references/phone.md` in anthropics/knowledge-work-plugins) tells readers to check the Zoom API Hub page for an operation and read the exact scopes there before implementation.